**Enabling the built-in browser without configuration keys**

When Claude Desktop on third-party (3P) is managed from the Enterprise Admin Console, the console replaces configuration keys as the way to control the built-in browser. Setup has a network part and a console part. On the firewall, permit `releases.claude.com`, which the site safety check needs. On claude.ai, go to **Organization settings**, find the **Desktop 3P** section, open **Capabilities**, and look under **Built-in browser**. The switch to turn on there is **Allow the built-in browser**, and it takes effect after a restart of the app.